The compact prompt skeleton for Seedance 2.0 Reference-to-Video (R2V), from the QuickDesign skill in anthropics/claude-plugins-community, has five lines. `@Image1` is the label of the first reference image.

```
@Image1 in the same exact setting throughout.
<one-sentence action/state for this segment>.
He/She/The person says: "<verbatim quoted speech for this segment>".
No music score. No subtitles or on-screen text.
Vertical 9:16 format.
```

For UGC (user-generated-content style) videos with several products, the skeleton gains the sentence `The held product matches @Image2 / @Image3 exactly.`, which ties the product to the second and third reference images.